The interactive MCP setup wizard was added in Claude Code 0.2.32. It let users add MCP servers to Anthropic's terminal coding tool through a step-by-step interface, and it was started by running this command:

```bash
claude mcp add
```

The wizard interface was later deprecated in version 0.2.108 in favor of other MCP commands.